Devon is hand-writing a typed data structure for a logistics dashboard. It must hold whatever Anthropic returns after his service registers a new shipper, and he doesn't want to miss a field.

The response comes from Create User Profile (`POST /v1/user_profiles`), a beta endpoint of the Claude API. In Anthropic's example, sent with no user-profiles beta header, the object has twelve top-level fields: `id`, `access_type`, `created_at`, `enforcement_actions`, `enforcement_status`, `external_user_details`, `metadata`, `name`, `policy_attestations`, `programs`, `type` and `updated_at`.

That shape depends on the headers. Under `user-profiles-2026-09-04` and earlier beta headers, `enforcement_status` and `programs` are absent, and `trust_grants` is served in place of `programs`. Under the legacy `user-profiles-2026-03-24` and `user-profiles-2026-08-18` headers, `external_user_details` is absent too. Devon's twelve-field structure matches requests sent without a user-profiles beta header.